Three projects share a roadmap at a telecom equipment maker, and the lead developer pencils in Claude Opus 5.6 for all of them on the strength of the company's existing no-retention arrangement. One is a manual-drafting tool, one does work under the Cyber Verification Program, and one is an app that uses App Attest.

Each needs its own answer. Having legacy zero data retention (Legacy ZDR) doesn't make every organization eligible to use Claude Opus 5.6 under it, so eligibility for the drafting tool must be confirmed or applied for. Eligibility also might not extend to requests made under the Cyber Verification Program, which has its own rules for Legacy ZDR. The third project sits outside this process: the Legacy ZDR eligibility rules for Claude Opus 5.6 don't apply to apps that use App Attest, or to requests that use Enterprise Frontier Safeguards (EFS).